**`iam/`: one access file per secret manager, one identity per server**

The `iam/` directory in the self-hosted Claude Managed Agents archive holds a file for each supported secret manager: AWS Secrets Manager, Google Cloud Secret Manager, Azure Key Vault and HashiCorp Vault. The files help you give the server a single identity and confine it to the name prefix reserved for the server's secrets. Azure is the exception to prefix confinement. A role there covers an entire key vault, so the deployment gets a key vault of its own, and that key vault must use Azure role-based access control.